**`mcp__plugin_<plugin>_<server>__<tool>`**

`mcp__plugin_<plugin>_<server>__<tool>` is the naming pattern for tools that come from an MCP server declared by a Claude Code plugin. Double underscores follow `mcp` and precede the tool name, while single underscores join `plugin`, the plugin name and the server name. For a `query` tool on the `db` server in `my-plugin`, the result is:

```text
mcp__plugin_my-plugin_db__query
```

Use this name in permission rules and in hook matchers. A hook matcher written with the server name alone never fires.